**License of the Anthropic SDK for Go**

The Anthropic SDK for Go, the library for calling the Claude API from Go applications, is licensed under the Apache License, Version 2.0. The project changed to that license from the MIT License, and the change left two exceptions. Versions released before the change remain under the MIT License, and so do third-party contributions merged before it.